**Q: I work in sales, not banking. The Tearsheets skill in the S&P Global Plugin is really just for bankers and research analysts, isn't it?**

It covers more than those two groups. The Tearsheets skill, which generates a one-to-two page company document in Word, supports four audience types, and each is optimized for a different use case:

- **Equity Research** gives buy-side and sell-side analysts an investment thesis snapshot.
- **Investment Banking / M&A** gives a company profile in transaction context.
- **Corporate Development** gives internal strategic teams an acquisition target profile.
- **Sales / Business Development** gives commercial teams client meeting prep.

The fourth type fits a sales role. The skill is part of the S&P Global Plugin in the anthropics/financial-services repository.